Curious about bringing his own AWS KMS key, an Owner at a film post-production house figures he can switch it on in the company's Claude Enterprise organization on a quiet Friday and see what happens.

Everyone would feel that experiment. Adding a customer-managed encryption key (CMEK) on Claude Enterprise turns off or changes some features for every user, and it can't be undone: the key can't be removed or replaced. The way to try CMEK first is in a separate organization. Before adding a key to the main one, he should know which features turn off or change. After **Encryption key configured.** appears there, his remaining job is to tell the editors and producers which features changed.